**What lets `/rewind` restore edited files in Claude Code**

When `/rewind` puts files back after Claude has changed them, it draws on snapshots that Claude Code took of the files Claude edited. Taking those snapshots is on by default. The setting behind the behavior is `fileCheckpointingEnabled`, a Boolean whose default value is `true`. All four kinds of settings file can hold it, so it can come from your user settings, a project's settings, local settings, or managed settings from your organization. In `-p` runs and Agent SDK sessions, only a managed `false` has an effect, and only from v2.1.331 onward.